Two tools make up the officially documented set for Zoom Docs over MCP, by the account of the Zoom plugin's zoom-mcp skill. The plugin is a partner-built Claude plugin in the anthropics/knowledge-work-plugins repository, and it sends Zoom Docs creation and retrieval to the `zoom-docs-mcp` server. Anyone looking for the documented tool names for that work will find `create_file_with_content` listed first and `get_file_content` second.